A freelance web developer, Kenji, ships a Claude Code plugin with a config template. Clients often leave entries blank or never fill them in, and he wants his script to fall back to something reasonable instead of acting on nothing.

In the YAML frontmatter of a `.claude/plugin-name.local.md` file (the block between the `---` lines), a field can be missing or empty in several forms:

```yaml
field1:
field2: ""
field3: null
```

The plugin-settings parsing guide from the plugin-dev toolkit (anthropics/claude-plugins-official) handles missing or empty fields by testing the parsed value for an empty string with `-z` or for the literal text `null`, and substituting a default when either matches. For `field1:` the parsed value is an empty string. `FRONTMATTER` below holds the extracted block.

```bash
VALUE=$(echo "$FRONTMATTER" | grep '^field1:' | sed 's/field1: *//')

if [[ -z "$VALUE" ]] || [[ "$VALUE" == "null" ]]; then
  VALUE="default"
fi
```